# Predict the outcome: five ways to follow a paused advisor call

**Starting point.** A Claude Messages API request uses the beta advisor tool (`advisor_20260301`, header `advisor-tool-2026-03-01`), with `claude-sonnet-5` as the executor doing the task and `claude-opus-5-6` as the advisor it consults. The response ends in `stop_reason: "pause_turn"`. It holds the advisor's `server_tool_use` block and no result for it. Predict each outcome before reading on.

**1. You append the assistant message unchanged and resend with the same tool and header.**
This is the correct resume. The API runs the pending call, and the executor's turn continues in the new response. Neither a user message nor a `tool_result` block is required.

**2. You resend with the advisor missing from `tools`.**
The API returns a 400 `invalid_request_error`. The pending block has no tool definition to run against.

**3. The resumed response also ends in `pause_turn`.**
A resumed turn is allowed to pause again. Repeat the step from case 1.

**4. The request enables Resumable Messages (beta), and you continue without a token.**
A 400 error is possible. With that feature on, continue by using the resumption token.

**5. The resume is valid, but the advisor call times out.**
The request does not fail. The `advisor_tool_result` block carries `error_code: "execution_time_exceeded"`, and the executor goes on without further advice.

**Follow-up: what does success look like in case 1?** With `claude-opus-5-6` as advisor, `content` is the encrypted `advisor_redacted_result`. Send it back unchanged, and the server decrypts it in the next request and renders the advice into the executor's prompt. Every advisor model follows the same round trip.